# Troubleshooting: MCP Icons That Do Not Appear

This entry covers icons in the Model Context Protocol (MCP) as designed in SEP-973, "Expose additional metadata for Implementations, Resources, Tools and Prompts." The symptom is that a server supplies `icons`, but a client does not display them.

**Check the image format.** Clients that render icons MUST support `image/png` and `image/jpeg` (and `image/jpg`). Support for `image/svg+xml` and `image/webp` is only a SHOULD, so an SVG-only or WebP-only list is not guaranteed to render. Since `icons` is a list, a PNG or JPEG entry can be included alongside.

**Check the MIME type.** If the server's MIME type for the file is missing or generic, override it with the icon's optional `mimeType` property. The value should be a valid MIME type for that file:

```typescript
const icon: Icon = {
  src: "https://example.com/logo",
  mimeType: "image/png",
};
```

**Check the host.** Consumers MUST take steps to make sure that an icon URL belongs to the same domain as the client/server or to a trusted domain. An icon hosted anywhere else does not meet that condition.

**Check for SVG precautions.** An SVG scales well, but it can carry executable JavaScript, and consumers MUST take appropriate precautions when consuming one.

**Check whether the client uses icons at all.** The field is optional, and a client that ignores it falls back to existing behavior.

**Check which rules the client follows.** SEP-973 is a Standards Track proposal that @jesselumarie created on 2025-07-15. It is Final and preserved as accepted, without later protocol changes. If observed behavior differs from it, consult the current MCP specification and its changelog, which are authoritative.